**New to Managed Agents here. I want my agent to have the standard toolset, but without web search or web fetch. Do I have to give up the whole toolset?**

You can keep the toolset and turn off just those two. In a Claude Managed Agents (beta) CreateAgent request, the `agent_toolset_20260401` entry in `tools` has a `configs` list where each item names one tool and can disable it. The same entry has a `default_config`, which can set a default permission policy:

```json
{
  "tools": [
    {
      "type": "agent_toolset_20260401",
      "default_config": { "permission_policy": { "type": "auto" } },
      "configs": [
        { "name": "web_fetch", "enabled": false },
        { "name": "web_search", "enabled": false }
      ]
    }
  ]
}
```

Here the default policy has type `auto`, and `web_fetch` and `web_search` are each switched off with `"enabled": false`.